**Prefix check versus prompt caching**

The prefix check resembles prompt caching on Claude Platform, but the consequence of a change is different. With prompt caching, altered content only misses the cache. With the prefix check, which models with preserved thinking such as Claude Fable 5.2 apply to thinking blocks sent back in a request, a change to `system`, `tools`, or an earlier message makes the thinking after that change invalid. Depending on the model, a request holding such invalid thinking may be rejected with a 400 error.